A contracts manager receives a message from a logistics supplier asking how a delivery clause should be read. The last line says the supplier may end the agreement, and renewal talks are under way. He would normally send the standard reply.

The legal-response skill in Anthropic's Legal Productivity Plugin has Claude check vendor questions against five escalation triggers, the conditions that rule out a templated response:

- The question involves a dispute or potential breach.
- The vendor is threatening litigation or termination.
- The question involves regulatory compliance, not just contract terms.
- The response could create a binding commitment or waiver.
- The response could affect an ongoing negotiation.

The termination threat matches the second trigger, and a reply during renewal talks could fall under the fifth. For `/legal-response vendor`, the skill tells Claude to stop, explain which trigger was detected and recommend an escalation path.